**When a client rewrites its conversation history mid-session, does the Compliance API local transcript always include everything the client resent?**

Not always. After a rewrite such as context compaction, the transcript inserts a marker message (`provenance.type` of `synthetic_marker`, meaning the endpoint generated it) and continues with the new content that the client sent.

Withholding applies when two conditions both hold: your Claude Enterprise organization has a finite retention period, and the new content includes assistant messages. In that case the new content is withheld up to and including its last assistant message, and a second marker notes this. You see only the user messages after that point, followed by the rest of the session.